A solo attorney, Ibrahim, has used Claude to polish his newsletter and is now curious about trying it in his practice. He has asked colleagues at lunch how they think about setting it up for that kind of work, and every answer has been different.

Anthropic addresses the topic directly in the Claude Help Center (support.claude.com). The "Privacy and legal" collection includes an article titled "Using Claude for Legal Work: Privilege, Confidentiality, and How to Think About Configuration". It covers three subjects for people who use Claude for legal work: privilege, confidentiality, and how to think about configuration. Ibrahim can find it by opening https://support.claude.com/en/collections/4078534-privacy-and-legal and looking for that title among the collection's 23 articles, which gives him Anthropic's own treatment of the subject to set beside his colleagues' opinions.